**Q: My dataset already has cell type annotations and I want to try scANVI. How do I tell the model where the labels are?**

Use the `labels_key` argument, which names the column holding the cell type labels. For scANVI, the scvi-tools model that is set up with such labels, you register the data through the `SCANVI` class. The data preparation reference of the scvi-tools skill in Anthropic's Bio-Research plugin gives this call:

```python
scvi.model.SCANVI.setup_anndata(
    adata,
    layer="counts",
    batch_key="batch",
    labels_key="cell_type"
)
```

In this example the labels sit in a column called `cell_type`. The other arguments work as they do for scVI: `layer="counts"` points to the raw counts and `batch_key="batch"` points to the batch column.